**Q: My Claude Code sessions get long. With screen reader mode on, how do I know who is speaking, and how do I find my way back to an earlier reply?**

Screen reader mode (Claude Code version 2.1.181 or later) puts a text label at the start of each part of the conversation:

- `you:` begins your messages.
- `claude:` begins Claude's replies.
- `tool:` begins tool activity.
- `Permission Required:` begins permission prompts.

These labels are searchable, so your terminal's search feature works as navigation. To get back to an earlier reply, search for `claude:`. Searching for `you:` moves among your own prompts, and searching for `Permission Required:` finds the places where Claude Code asked for permission.